Hassan is building a tutoring service that sends the same long set of course notes with each student question. Some students reply within a minute and others return much later. Reading the price list, he asks how long the stored notes are assumed to last at the rates shown.

On the Claude Platform, the feature is prompt caching, which gives Claude background knowledge and examples while reducing cost and latency for long prompts. Anthropic notes that the listed prompt caching prices reflect a 5-minute TTL, or time to live. That condition covers the read and write prices shown for Fable 5.1, Opus 5.5, Sonnet 5.5 and Haiku 5.5, which differ by model. Sonnet 5.5, for example, lists $0.10 per million tokens read and $2.50 written. Extended prompt caching is also available, which Hassan should look into for his slower students.